The `messages.stream` helper of the Anthropic Python SDK opens as a context manager, written `async with` on the async client. Within the block, `stream.text_stream` yields the reply's text, `await stream.get_final_message()` returns the final message, and `message.to_json()` turns that message into printable JSON.

```python
import asyncio
from anthropic import AsyncAnthropic

client = AsyncAnthropic()


async def main() -> None:
    async with client.messages.stream(
        max_tokens=1024,
        messages=[{"role": "user", "content": "Say hello there!"}],
        model="claude-opus-5-6",
    ) as stream:
        async for text in stream.text_stream:
            print(text, end="", flush=True)
        print()

        message = await stream.get_final_message()
        print(message.to_json())


asyncio.run(main())
```